# Vocabulary of Enterprise Frontier Safeguards

**Enterprise Frontier Safeguards (EFS).** A beta offering that gives Zero Data Retention to eligible organizations using Claude's most capable models. It is provided under the customer's agreement with Anthropic, for example the Internal use only terms, the Commercial Terms of Service and the Service Specific Terms.

**Zero Data Retention (ZDR).** Under EFS, Anthropic doesn't retain your prompts and responses. This reaches Messages API requests in a workspace configured for EFS. It stops short of data that Claude Platform features store for their own use.

**Customer-owned storage.** Storage belonging to your organization, and the first of the two parts of EFS. Sealed Safety Data is written there.

**Review of Safety Cases.** The second part of EFS, carried out by people at your own organization.

**Transcript.** The readable copy of a prompt and its response. Requests sent through the Batch API have none, which leaves your team unable to review them.

**Anthropic-managed storage.** The arrangement in which Anthropic holds encrypted copies of a workspace's prompts and responses. Because those copies exist, a workspace using this storage is not on EFS.

**Enterprise Data Controls.** An offering whose workspaces remain on Anthropic-managed storage. Its main difference from EFS is the location of Sealed Safety Data: EFS places that data in storage you own, and this placement is why EFS counts as ZDR. On Claude Platform, an organization with Enterprise Data Controls can gain further control over its data by using a customer-managed key and by turning off Anthropic Human Review.